Hamish keeps his bike repair shop's accounts in Xero. He can see a payout from his card processor sitting in his books, yet the month-end spreadsheet shows that row in yellow, not green, and he wants to know why.

The row may carry the status `UNRECONCILED_IN_LEDGER`, one of five values on the Reconciliation sheet that the month-end-prep skill in Anthropic's small-business plugin builds to compare ledger deposits with processor settlements. The skill's Close Packet Format Reference describes this status as the bank-feed case: the payout is a ledger line that has not yet been matched to a document. The reference calls it "the usual Xero shape." The payout is present in the ledger, and the match to a document is what remains outstanding. Because `DATE_MISMATCH` also has a yellow fill, Hamish should read the cell's text to confirm which status he has.